**I've never built a phone integration before. Is there some overall order of steps I should follow for Zoom Phone, from setup to keeping it running?**

Yes. The Zoom plugin, a partner-built Claude plugin in Anthropic's knowledge-work-plugins GitHub repository, has a phone skill that sets out a lifecycle of seven stages. In order they are Provision, Authorize, Initialize UI, Engage, Persist, Post-call and Operate. The first two get the account and the OAuth app ready, and Initialize UI loads the Smart Embed iframe or script. Engage covers starting calls or SMS and receiving events, Persist and Post-call save what happened, and Operate deals with deprecations and mapping updates.